**Excluding custom tools from `web_fetch` URL sources**

Between 1 and 128 differently named tools can be excluded from contributing URLs that an agent's `web_fetch` tool may fetch. Excluding nothing is expressed with "all", since an empty exclusion list is rejected. In the `anthropic_beta_agents` data source of the Anthropic Terraform provider, the excluded tools appear under `client_tool_results`, the block for custom tools' results, in this read-only list:

```
web_fetch.url_sources.client_tool_results.except.tools
```